**A hackathon idea that might become a product**

Over one weekend, a student team wants to build a campus lost-and-found bot that matches short item descriptions and replies instantly. They have little money, expect to rewrite prompts constantly, and hope for heavy traffic if it catches on.

The efficiency-first approach, which starts with the faster and more cost-effective Claude Haiku 5.5, fits every part of that picture. It is best for initial prototyping and development, tight latency requirements, cost-sensitive implementations, and high-volume straightforward tasks. It allows quick iteration, keeps development costs lower, and is often sufficient for many common applications.

The team implements on Haiku 5.5, tests the matching thoroughly with sample reports, and evaluates whether the results meet their needs. A stronger model enters the picture only if testing exposes a specific capability gap.